To check how a cross-system integration turned out, a UMAP can be colored three ways: by system, by leiden cluster and by cell type. Producing that plot takes the latent representation from the trained model, stored in `adata.obsm["X_integrated"]`, followed by neighbor computation, UMAP and Leiden clustering.

```python
adata.obsm["X_integrated"] = model.get_latent_representation()
sc.pp.neighbors(adata, use_rep="X_integrated")
sc.tl.umap(adata)
sc.tl.leiden(adata)
sc.pl.umap(adata, color=["system", "leiden", "cell_type"])
```

The bio-research plugin's scvi-tools skill ends its basic sysVI workflow with these calls, as Step 4.